**I ran `/mcp` in Claude Code and next to my server it says some tools were "left out". The server connects fine. What's happening?**

Claude Code is holding those tools back because of their input schemas, the definitions of the arguments each tool accepts. When the Anthropic API would reject a tool's input schema, Claude Code does not give that tool to Claude. You see this in one of two wordings. Beside the MCP (Model Context Protocol) server in `/mcp`, it appears as `N tools left out`. It can also appear as a full message:

```
Claude wasn't given N tools because the Anthropic API would reject their input schemas
```

In both, `N` is the number of withheld tools. The place to look is those tools' input schemas.